**Apps, QR codes, embed code and sign documents in Claude**

Apps are the subject of three tool names, `create_app`, `edit_app` and `download_app_mobile_export`. QR codes have `generate_qr_code`, embed code has `get_embed_code`, and sign documents have `create_sign_document`. These six tools are listed in the Claude marketplace for the Jotform connector, in addition to the tools it offers for forms and for their submissions.